Whoever operates a model gateway receives the tokens that a self-hosted Claude Managed Agents server sends to it. If a Microsoft Entra ID token were issued for a resource other than the gateway, the operator could use it to act as the server there. For a gateway that verifies Entra ID tokens against its own app registration, request tokens for that registration alone. Take its application ID URI or application ID, add `/.default`, and supply the result as `scope` with the `azure` supplier:

```yaml
inference:
  credentials:
    supplier: azure
    azure: { scope: "api://11111111-2222-3333-4444-555555555555/.default" }
```